**Q: I use `CLAUDE_CODE_TRANSCRIPT_LOCAL_GC`, but one large transcript file wasn't rewritten this time. Bug?**

Probably not. Claude Code 2.1.296 (October 9, 2026) improved `CLAUDE_CODE_TRANSCRIPT_LOCAL_GC` by adding a threshold: a large transcript file is no longer rewritten when the rewrite would free under 10% of it. If your file had less than a tenth of its size to reclaim, leaving it untouched is the intended result on 2.1.296 and later. To see whether your installation includes this change, run `claude --version` and compare the number against 2.1.296.